An undergraduate named Sina uses Claude on the Free plan and has a `.pdb` file from her biochemistry course. She assumed that looking at it in three dimensions would require an upgrade.

It doesn't. Claude shows a protein's `.pdb` or `.cif` file in 3D without Claude Science added, and this includes the Free plan. Sina just selects the file in her chat on a computer. What she can't do there is comment on the structure or convert it; those actions need Claude Science added on a paid plan. Her tutor, who works under an organization's account, faces extra conditions. Team and Enterprise plans need **Artifacts** switched on, and in some organizations attached files open as text instead of in the viewer.